**Q: My first design-doc draft from Claude Cowork was decent, but it doesn't sound like our team, and I can't tell which claims to double-check. Any tips?**

There is a fix for each problem. For tone, take an example you like, such as a past design doc, and drop it into the working folder that Claude reads from. Claude matches its structure and voice. For review, add this line to your prompt:

```
flag anything you're not confident about
```

Claude then marks the points it is unsure of, which tells you where to look first when you go through the draft.